A Zoom API call can fail even though authentication succeeded. In that situation, scope and resource ownership deserve a look before any time goes into debugging the endpoint itself. This ordering is the closing item in the list of common integration mixups in the "REST API 5-Minute Preflight Runbook", which ships with the partner-built Zoom plugin in Anthropic's knowledge-work-plugins repository on GitHub.